Prompt caching is switched on for a bowling alley's league-scoring agent, yet it never seems to help. The loop holds a fixed number of screen captures by discarding the oldest one on each turn.

That habit is the cause. In a loop built on Claude's computer use tool, removing one screenshot every turn invalidates the cache every turn. Pruning should happen in batches, with several screenshots removed at once. A reasonable default is to prune every 25 turns and keep the last three screenshots each time. Two conditions apply. Pruning is meant for models without preserved thinking; on models that have it, on-demand compaction (beta) is preferred, because pruning invalidates later thinking. And if the screenshots exceed the stricter width and height limit for requests with more than 20 images, pruning must run often enough to stay at 20 or fewer.